An employment lawyer juggles several separate files and wants each contractor analysis kept with the one it belongs to. The worker-classification skill, in the employment-legal plugin of Anthropic's claude-for-legal GitHub repository, handles this by checking `## Matter workspaces` in the practice-level CLAUDE.md.

When `Enabled` is `✗`, the default for in-house users, the skill uses practice-level context and the matter machinery stays invisible. When it is enabled and no matter is active, Claude is told to ask which matter applies; the lawyer runs the switch command or says `practice-level`:

```
/employment-legal:matter-workspace switch <slug>
```

The skill then loads that matter's `matter.md` for context and overrides, and writes outputs here:

```
~/.claude/plugins/config/claude-for-legal/employment-legal/matters/<matter-slug>/
```

It also tells Claude never to read another matter's files unless `Cross-matter context` is `on`.